The Anthropic Ruby SDK is the `anthropic` gem, installed with `bundle add anthropic` and loaded with `require "anthropic"`. `Anthropic::Client.new` creates a client, and `client.messages.create` sends a Messages API request with `model`, `max_tokens` and `messages`. The reply is in `message.content`. The constant `Anthropic::Model::CLAUDE_OPUS_5_6` picks Claude Opus 5.6:

```ruby
require "anthropic"

client = Anthropic::Client.new
message = client.messages.create(
  model: Anthropic::Model::CLAUDE_OPUS_5_6,
  max_tokens: 1024,
  messages: [{ role: "user", content: "Hello, Claude" }]
)
puts(message.content)
```